To name saved files, a property-management agent's executor takes the address each inspection report came from and turns it into a filename. It also passes that address to Claude untouched. After redirects, the address trails a long signature string.

Both habits are risky with the browser use tool (`browser_toolset_20260801`). A download entry in `browser_state.state_changes` has a `url` that comes from the remote server, and after redirects it often carries signed query-string credentials. The Claude API renders the value into text that Claude reads.

Strip the query parameters you don't want in Claude's context, then sanitize the URL before you report it or build a filesystem path from it. A cleaned entry looks like this:

```json
{
  "type": "download_started",
  "download_id": "dl-3",
  "url": "https://example.com/reports/unit-12.pdf"
}
```

The API's length and character limits are only a minimum and don't replace this cleanup.